**Running app logic on entering and leaving a Zoom meeting**

An app often has its own code to run once it is in a meeting and again when the meeting is over. The Windows Meeting SDK example in the partner-built Zoom plugin (`anthropics/knowledge-work-plugins`) handles this inside `onMeetingStatusChanged` by invoking stored callbacks, and only when they are non-null. Status `MEETING_STATUS_ENDED` leads to `onMeetingEnded()`, and `MEETING_STATUS_INMEETING` leads to `onInMeetingCallback()`:

```cpp
        case MEETING_STATUS_INMEETING:
            std::cout << "[MEETING] Status: IN MEETING" << std::endl;
            if (onInMeetingCallback) {
                onInMeetingCallback();  // Trigger custom logic
            }
            break;
```